**`CLAUDE_ASYNC_AGENT_STALL_TIMEOUT_MS`**

`CLAUDE_ASYNC_AGENT_STALL_TIMEOUT_MS` is the Claude Code environment variable that holds the stall timeout for subagents, in milliseconds. On Claude Code v2.1.286 or later it covers workflow agents too. The default is `600000`, which is 10 minutes. That default is not fixed: raising `CLAUDE_STREAM_IDLE_TIMEOUT_MS` while the stream watchdog is on pushes it up as well. This example sets a 20-minute stall timeout:

```bash
export CLAUDE_ASYNC_AGENT_STALL_TIMEOUT_MS="1200000"
claude
```